# Design note: serving fresh skills to Claude for Microsoft 365

## Context

The Claude for Microsoft 365 add-in, deployed through a third-party platform, reads admin-provisioned skills from our bootstrap endpoint, then downloads skill files from the `url` of each entry. Failures reach our OpenTelemetry collector as `Bootstrap skill failed to load`, with a `reason`.

## Decision 1: bootstrap responses are never cached

Every bootstrap response carries this header:

```http
Cache-Control: no-store
```

It stops any cache between the add-in and the endpoint from replying with an older copy. Leaving `Cache-Control` off is not a substitute, since a response that has `Last-Modified` and no `Cache-Control` can be stored as well.

## Decision 2: hash and file ship together

Each `url` entry gets a `sha256`, and we update it whenever the file changes. Two reasons report errors here. `sha256_malformed` says that the value is not 64 hexadecimal characters. `sha256_mismatch` says that the file doesn't match the value, where the file is the download or, for an inline entry, the decoded bytes of `content`. If we change a file and forget its hash, panes that already hold the skill keep their copy and send no warning until they load again.

## Decision 3: the file host must finish within 15 seconds

A download that exceeds 15 seconds is logged as `TimeoutError` or `AbortError`, and time spent waiting for a connection counts toward the limit. We serve long lists of files over HTTP/2 for that reason. An error status from the file's server is logged as `http_error`, with the code in `http_status`. The add-in doesn't retry skill file downloads.